`listed.Data[0].ID` is the resource ID of the first resource returned when Go code lists the resources of a Claude Managed Agents session with `client.Beta.Sessions.Resources.List`. A resource ID is what `client.Beta.Sessions.Resources.Update` takes to identify a mounted GitHub repository, and the repository's URL and mount path do not play that role. Both methods are in the beta namespace of the Anthropic Go SDK.

```go
listed, err := client.Beta.Sessions.Resources.List(ctx, session.ID, anthropic.BetaSessionResourceListParams{})
if err != nil {
    panic(err)
}
repoResourceID := listed.Data[0].ID
```